**Q: I read that Claude Code 2.1.89 switched everyone over to flicker-free rendering automatically. True?**

Not true: in Claude Code 2.1.89 it was added as an opt-in. That release introduced the environment variable `CLAUDE_CODE_NO_FLICKER=1`, and setting it opts you into flicker-free alt-screen rendering with virtualized scrollback. Updating to 2.1.89 alone did not turn the mode on; you had to set the variable to `1`. One way is to set it when launching:

```bash
CLAUDE_CODE_NO_FLICKER=1 claude
```